Teams that already manage AWS credentials and IAM policies can keep using them when they build with Claude, staying inside familiar tools and permissions. Two AWS services are involved: AWS IAM handles authentication, and CloudTrail handles audit logging. Anthropic described this arrangement on May 11, 2026 as how access works on the Claude Platform on AWS.